One TypeScript function writes catalog blurbs for a public library, and a setting picks either Opus 4.7 or Claude Opus 5. A comment above the call reads "nothing set, so no reasoning step." That comment is true for only one of the two models. In the Claude API, leaving out the `thinking` parameter on Opus 4.8 or Opus 4.7 meant no extended thinking. On Claude Opus 5, thinking is on by default: an omitted `thinking` runs adaptive thinking, exactly as if the request had sent this:

```typescript
thinking: { type: "adaptive" },
```

If the librarians want Claude Opus 5 to skip thinking, the request must say so with `thinking: { type: "disabled" }`. Claude Opus 5 accepts that only at effort `high` or lower; combined with `xhigh` or `max` in `output_config.effort`, it returns a 400.